**Where a Windows 10 user's data ends up with MSIX**

A user with no data yet gets `%LOCALAPPDATA%\Claude-3p\` as the application-data directory of MSIX-installed Claude Desktop on third-party (3P) when the app is 7.37095.0 or later and the system is Windows 10 version 21H2 or later or Windows Server 2022. The Microsoft Store package is an exception, as is endpoint security software blocking the program that creates the directory. Existing data in the `Packages` folder isn't moved. On systems older than Windows 11 (build 22000), therefore, also check `%LOCALAPPDATA%\Packages\Claude_pzs8sxrjxfjjc\LocalCache\Local\Claude-3p\`.